**Keeping the whole message from a long streamed response**

Some programs must stream a long Claude reply but still want the finished message as one object, for instance to read its text as a single string and check its `stop_reason` afterward. In the Anthropic Python SDK, open the stream, store the final message, and concatenate only the text blocks. The method that opens the stream is `client.messages.stream`, and the one that yields the complete message is `get_final_message()`.

```python
from anthropic import Anthropic

client = Anthropic()
MODEL_NAME = "claude-sonnet-5-5"

def get_long_completion(messages):
    with client.messages.stream(model=MODEL_NAME, max_tokens=32000, messages=messages) as stream:
        narration_response = stream.get_final_message()
    text = "".join(block.text for block in narration_response.content if block.type == "text")
    return text, narration_response.stop_reason
```